The OpenTelemetry overview is the Claude Platform page for comparing what SDK tracing covers with what API tracing covers. Beyond that comparison it includes example traces, content modes and limits, and token counting rules. A developer who has not yet picked a tracing form can find it at `https://platform.claude.com/docs/en/manage-claude/opentelemetry.md`.